**What do I do with this `page_8aW5...` string?**

*The users call returned `"has_more": true` and a `next_page` value. Should I decode it, or switch `page` to 2?*

Neither. The Compliance API's directory endpoints, such as List organizations and List organization users, paginate with a token. When `has_more` is `true`, pass `next_page` back exactly as received in the `page` query parameter:

```bash
curl --fail-with-body -sS -G \
  "https://api.anthropic.com/v1/compliance/organizations/91012d09-e48b-438e-a489-1bebfd8fa6f9/users" \
  -H "x-api-key: $ANTHROPIC_COMPLIANCE_ACCESS_KEY" \
  -H "anthropic-version: 2026-10-21" \
  --data-urlencode "page=page_8aW5kZXgicG9zaXRpb25fdG9rZW5fOTE0"
```

Repeat while `has_more` stays `true`. The Activity Feed in the same API works differently, using `before_id` and `after_id` cursors, so keep the two paging routines separate.